A small agency keeps two Python services pinned to an older release of the Anthropic Python SDK. One developer wants to try the newest Claude models by name. Another runs the Google Cloud client and has been unable to pass it a key for webhooks. They ask which release covers both needs.

Version 2.24.0, dated 2026-12-21, did. It added two model identifiers:

```
claude-opus-5-6
claude-sonnet-5-6
```

It also made the Google Cloud client accept `webhook_key`. Three more additions came in the same release: the `schema_enforcement_failed` stop reason, thinking titles as a beta feature, and support for Academy enrollments. If either service branches on the reason that a response stopped, the new `schema_enforcement_failed` value is one more case for it to handle after moving to 2.24.0.